# How to send a PDF to the Messages API with the `ant` CLI

The `ant` command-line tool can read a local file into a Claude API request through a file reference, which is a path prefixed with `@`.

1. Write the message as a structured value for `--message`.
2. Add a `document` content block whose `source` has `type: base64` and `media_type: application/pdf`.
3. Set `data` to the path, with `@` in front and quotes around it.
4. Add a `text` block with the instruction.

```bash
ant messages create \
  --model claude-opus-5-6 \
  --max-tokens 1024 \
  --message '{role: user, content: [
    {type: document, source: {type: base64, media_type: application/pdf, data: "@./scan.pdf"}},
    {type: text, text: "Extract the text from this scanned document."}
  ]}'
```

No manual encoding step is needed. The CLI detects the file type and base64-encodes binary files itself. To set the encoding yourself, use `@data://` for base64 or `@file://` for plain text.

The quoted `@` form also works in string-valued fields of a stdin document, as in `system: "@./prompts/researcher.txt"`. Uploading is written differently, because `--file` is a flag that takes a path and accepts it bare: `ant files upload --file ./report.pdf`.

If a value in the message must begin with a literal `@`, escape it so that it is sent as text. The quoting inside the YAML or JSON determines the escape, and the shell's quotes around the whole value don't count. Write `"\\@username"` for a double-quoted YAML or JSON string. Write `\@username` when the YAML string has single quotes or none.